**Can the Anthropic Rust SDK use the system TLS stack instead of rustls?**

It can, through the optional `native-tls` Cargo feature. TLS is the encryption layer of the SDK's HTTPS connections to the Claude API, and rustls is the TLS library that the `anthropic` crate uses without this feature. Turning `native-tls` on puts the system's TLS library in the place of rustls. Enable it the way you enable any of the crate's features:

```bash
cargo add anthropic --features native-tls
```

If rustls suits your project, leave the feature off. The Rust SDK is in beta, which means that minor releases before version 1.0 can include breaking changes.